Fatima, a data engineer at a weather analytics firm, holds a Google access token and wants Terraform to use it for the firm's Claude workspace on Google Cloud. She can't tell which setting it belongs in.

It goes in `auth_token`, a sensitive argument of the Anthropic Terraform provider whose meaning depends on `platform`. In general it is a bearer token. When `platform` is `google_cloud` it is a Google access token, and when `platform` is `aws` it is an API key. It isn't available when `platform` is `bedrock`.

The environment variable `ANTHROPIC_AUTH_TOKEN` can also set it when `platform` is `anthropic`. That doesn't cover Fatima's case, so she sets the argument in her provider block. `auth_token` conflicts with `api_key` and `profile`, meaning it can't share a block with either one.